Not every access level works with every linked cloud account. For an AWS account or a Google Cloud project, the use that you declare in Anthropic's Verification Portal during linking matters. An account marked **Customer use**, meaning that it runs a product or service for people outside your business, doesn't work with certain access levels. Those levels need an account marked **Internal use**.